**Q: We've only set up the ICD-10 and NPI connectors so far. I figure the anthropics/healthcare Prior Authorization Review skill can run in a partial mode until we add the last one. Can it?**

No. The skill requires all three MCP connectors to function: CMS Coverage (coverage policy search and retrieval), ICD-10 (diagnosis code validation) and NPI (provider verification). If one is unavailable, the Intake & Assessment subskill tells Claude to display this error, then exit the subskill and return to the main menu:

"MCP Connector Unavailable - Cannot access required healthcare data connectors. This skill requires all three MCP connectors (CMS Coverage, ICD-10, NPI) to function. Please configure the missing connectors and try again. See README Prerequisites for setup instructions."